**Why selection results flatter the winner in a Claude cost search**

A search that picks a cheaper Claude configuration uses eval runs to choose, and a run that earns a selection may be a favorable draw. A measured migration on a frontier-hard eval shows the gap in both quality and cost.

The search is a walk over cells, where a cell is one model tier at one effort level and passing means clearing a pre-registered quality floor. Replayed on this eval, the walk starts at the entry tier's low-effort cell, which fails. Moving right, the same tier at medium effort passes by one point, so it is run again before becoming the incumbent. The walk steps down to the mid tier at low effort, and a fail there would send it to the mid tier at medium effort, where it stops.

The quality gap appeared at the confirm, the pre-registered fresh runs of the winner. The selection pass had scored 11 of 20. Three fresh runs of the identical configuration scored 11, 6 and 11, which failed the confirm's stability clause. The headline therefore had to come from the confirm.

The cost gap ran the same direction. Against the same model's high effort setting, the single cheapest selection pass showed -50% while the fresh-run mean showed -46%. Against the old-model baseline, the pair was -48% and -43%. All four figures were costed from the eval harness's own token ledger. The means, -46% and -43%, are the ones to report.